Errors from an MCP tool should tell the reader two things, namely the cause of the failure and the path to recovery. Structured data in a successful result should appear twice, once in the `structuredContent` field and once as serialized JSON text. Declaring an `outputSchema` is reserved for always-JSON tools. All three expectations are listed under tool design in the SDK v2 quality checklist of the mcp-builder skill, found in the anthropics/skills repository.